Marta's architecture firm moved everyone into a new Slack workspace. As an Owner of the firm's Claude organization, she wants Claude's stored record of the old workspace cleared in one step.

Claude Tag, which runs Claude in Slack, does this when an Owner disconnects the workspace in Claude admin settings. Anthropic then deletes:

* the workspace's sessions and transcripts, including members' direct-message conversations there
* channel, workspace, and direct-message memory
* routines (scheduled and run-once tasks) set up in its channels, and artifacts published from them
* its scopes (per-workspace and per-channel settings), with their instructions and bundle bindings
* the links between members' Slack and Claude accounts

On Enterprise Grid, account links stay while another workspace in that Grid, or the Grid itself, is still connected to the organization. Marta shouldn't reconnect right away, because pairing the same workspace to the same organization again within a few minutes can cancel the deletion.